A payments company runs an on-call bot, and its engineers use Claude Enterprise while debugging outages. Twice now, a responder has hit their monthly cap mid-outage and waited for an admin to wake up.

The Spend Limits API, available to Claude Enterprise organizations only, lets the bot lift that cap for the length of the incident:

1. Read the responder's current cap with `GET /v1/organizations/spend_limits/effective` and record it.
2. Raise it with `POST /v1/organizations/spend_limits` when the incident starts.
3. Roll it back after the incident closes.

Gate the raise on the company's incident management system. For example, the bot can require a live incident ID with that member assigned to it before it calls the API. The bot needs an Enterprise Admin API key with `read:spend_limits` for the read and `write:spend_limits` for `POST` and `DELETE` calls.